**Leaving or closing a Claude Code mod's pane**

To shut a focused pane that a Claude Code mod opened, the user presses Ctrl+X and then X, which takes effect even in the middle of typing in one of the pane's fields. To go back to the prompt from the pane or from the band above the prompt, the user presses Esc, which returns keyboard focus there. A mod author who wants that one key to dismiss the pane as well sets `closeOnEscape: true`.